Halfway through a sentence, the migration guide that a backend developer requested from Claude Sonnet 5.5 through the Claude API simply stops. He checks the reason in the Anthropic Python SDK, where `message` is the response:

```python
print(message.stop_reason)
```

The output is `max_tokens`, so the response hit the length limit of that request. On a current model, the way to get the rest is a new user turn in the conversation:

```python
{"role": "user", "content": "Continue exactly where you left off."}
```

He should not end the request with an assistant message holding the partial text. That technique, assistant prefill, is accepted only on the legacy Claude Haiku 4.5, while Claude Opus 5.5, Claude Sonnet 5.5, Claude Fable 5.1 and Claude Haiku 5.5 reject it with a 400 error. Raising `max_tokens` also helps, as current models accept up to 128K output tokens.